**"ngrok URL changes every restart"**

The entry "ngrok URL changes every restart", in the Team Chat troubleshooting guide of the partner-built Zoom plugin (anthropics/knowledge-work-plugins), describes how ngrok's free plan behaves: the URL is different each time ngrok starts. Two remedies are listed. One is an ngrok auth token for persistent URLs, which the guide marks as paid. The other reads the webhook URL from an environment variable, for flexibility:

```javascript
const WEBHOOK_URL = process.env.WEBHOOK_URL || 'https://YOUR_PUBLIC_WEBHOOK_URL/webhook';
```